Content that appears to contain a credential can be denied by a Claude Code hook using one regular expression. The hook pulls `.tool_input.content` from its input and looks for a word such as `password`, `secret`, `token` or an API key variant, with a run of at least 20 letters and digits close behind:

```bash
grep -qE "(api[_-]?key|password|secret|token).{0,20}['\"]?[A-Za-z0-9]{20,}"
```

A hit sends `{"decision": "deny", "reason": "Potential secret detected in content"}` to stderr with exit code 2, and content with no hit gives exit code 0. The plugin-dev plugin's hook-development skill names this example Secret Detection in `references/advanced.md`.